**Q: Our night shift runs past midnight. Surely the standard is to book it to the day it started, so why does Claude for Manufacturing onboarding bother asking?**

There is no such standard, according to the plugin's `time-config.md` reference. A shift that crosses midnight can belong to the day it started or the day it ended, and both conventions are in use. Claude therefore asks each site which one it follows. A wrong answer moves an entire shift of output onto the wrong day. The file describes the visible effect: the day looks bad and the next day looks good.